A language-learning app calls Claude for two things: replying to students in a live chat, and writing a weekly progress summary that goes out by email on Sundays. Both kinds of call go through the same code path, and the team wants a lower bill without making the chat feel slow.

The sorting question on Claude Platform is whether anyone is waiting on the response. Every request that no one is waiting on should go through the Batch API, which charges 50% less per token and returns results within 24 hours. Everything else stays on the interactive path.

For this app, the chat replies remain interactive because a student is watching the screen. The weekly summaries move to the Batch API, submitted at least 24 hours before the Sunday email so that they are ready in time.